**Q: When skill-creator's optimization loop finishes, the winning description is whichever scored highest on the training prompts, isn't it?**

No, it is chosen by test score. The `scripts.run_loop` script in the skill-creator skill, from Anthropic's claude-plugins-official repository, divides the test prompts into a train portion and a held-out test portion. On finishing, it opens an HTML report in the browser that shows the results for each iteration, and it returns JSON containing `best_description`. That description is selected by its test score rather than its train score, and the stated purpose is to avoid overfitting.